Priya teaches a weekend coding class and wants to hand her students one small, official file that shows how to package guidance for Claude Code, so they can copy its shape. The file she needs is example-skill, part of the example-plugin in Anthropic's GitHub repository anthropics/claude-plugins-official. It lives at `plugins/example-plugin/skills/example-skill/SKILL.md` and is marked version 1.0.0.

A skill is a capability that Claude uses on its own when the task calls for it, and example-skill exists as a reference template for writing one. Its opening line states the purpose: "This skill demonstrates the structure and format for Claude Code plugin skills." Priya's students can read it to see the folder layout, the frontmatter fields, advice on writing descriptions, content guidelines and best practices, all in a single SKILL.md file.